**I signed in to the `ant` CLI with `--scope "org:admin"`. Can I reuse that token to send prompts to Claude?**

No. A token from `--scope "org:admin"` can manage your organization through the Claude Admin API, but it can't call Claude.

That flag is the fallback. The standard way to request admin rights is `--admin`, which adds the `org:admin` scope to the scopes a sign-in already asks for:

```bash
ant auth login --profile admin --admin
```

When that sign-in fails with `This organization doesn't allow signing in without an API key`, you rerun the sign-in commands with the other flag in its place:

```bash
ant auth login --profile admin --scope "org:admin"
```

If your token later expires and you have to sign in again, repeat whichever form you used.